A research software engineer is setting up an analysis environment for a wet-lab group. The cleanup stage is settled, and she needs names of tools and methods for the stages that typically follow it.

Among the next steps it lists after single-cell RNA-seq quality control (QC), the single-cell-rna-qc skill in Anthropic's bio-research plugin attaches names to three. For ambient RNA correction it names SoupX and CellBender. For doublet detection it names scDblFinder. For normalization it names log-normalization ("log-normalize") and scran. The remaining two steps, feature selection and dimensionality reduction and then clustering and cell type annotation, come with no named tool. SoupX, CellBender, scDblFinder and scran do not appear among the listed requirements of the QC script `scripts/qc_analysis.py`, which are anndata, scanpy, scipy, matplotlib, seaborn and numpy.